EULER, a partner program plugin in the Claude marketplace, includes five referral tools among the 24 tools that it lists:

- `referrals`
- `submit_referral`
- `get_outbound_form`
- `send_outbound_referral`
- `resolve_referral`

They appear one after another in EULER's tool list, in this order, directly after `partner_artifacts` and directly before `get_search_deals`. The marketplace listing gives each of these tools by name only.